**Q: Intermittent 404s on continue requests, only when streaming, and the thread is seconds old. What race am I hitting?**

Check when you fire the continue request. On a message thread (Messages API beta, header `message-threads-2026-08-12`), each follow-up names the prior response in `previous_message_id`. A streamed response reveals its `id` in the `message_start` event, but you should continue from it only after `message_stop`. A continue request sent between those events can return a 404.

Record the `id` at `message_start`, hold the next request until `message_stop`, and then send:

```json
"thread": {"type": "continue", "previous_message_id": "<id from message_start>"}
```

Threads are best-effort and `thread_not_found` has other causes, such as a turn the API didn't store, so keep a replay path that sends the full conversation in a new create request.